To learn from a trace which Claude model actually answered a Messages API call, the requested name isn't enough, because a model alias or a fallback model can make the serving model different from the one asked for. The OpenTelemetry span `anthropic.messages.create`, emitted by both the Claude API and the Anthropic SDK, records the serving model in `gen_ai.response.model` and the request's `model` value in `gen_ai.request.model`. To match that span to a specific response, read the response's `id` from `gen_ai.response.id`. The operation is labeled `chat` in `gen_ai.operation.name`.